An offboarding checklist at a museum includes the line "replace anything that will break when this person's account closes." The departing employee is the primary owner who created the key behind a script that configures Claude in each exhibition's Slack channel. The developer wonders whether the script will fail on her last day.

It won't fail for that reason. The script calls the Claude Tag API, a beta for Claude Enterprise organizations that manages Claude Tag, Claude's teammate role in Slack. It authenticates with an Enterprise Admin API key that has the `read:claude_tag` scope, plus `write:claude_tag` to make changes. That key belongs to the organization rather than to its creator, so it keeps working after she leaves.

The same property calls for care. Her departure doesn't switch the key off, so it shouldn't be shared or checked into source control.